`created_by.iam_user_actor` on the `anthropic_beta_bedrock_memory_store` resource of the Anthropic Terraform provider describes an IAM user that created the Amazon Bedrock memory store. It has two read-only strings. `arn` is the IAM user's ARN at the time of the request, and `iam_user_id` is the user's unique ID. Renaming the IAM user changes its ARN and leaves its ID as it was.